Seat-map questions sent to a theater's box-office assistant sometimes get a wrong answer from Claude on the first try in testing, so the test runner asks again and marks the case green if the second answer is right. The developer wonders whether those greens should count while tuning prompts.

In the `/claude-api hillclimb` flow, which repeatedly runs a fixed eval and edits the app to move its score, the default answer is no. Scoring is strict per attempt: a case that passed only on a retry is recorded as a fail.

There is one exception. The app's developer can decide on another rule, for instance counting a pass on retry as a pass. Without that decision, the strict rule stands, and the box-office cases that needed a second try go into the failure column.